A sales rep wants Claude's email drafts to sound like him. A friend at another company described a button that studies sent mail, but he can't find it. His firm's deployment has no Claude accounts, and his Office build doesn't tell the add-in who he is.

The feature is the writing style guide in Claude for Outlook, part of Claude for M365. Chat history can fall back to a per-installation identifier, but the style guide cannot. With neither a Claude account sign-in nor a Microsoft Entra ID identity that Office can read, the add-in has no per-user key to mark a guide with. It then does not learn from sent mail, does not offer the "Learn my writing style" button, and does not send a guide that an earlier version built. He can still type a description of his style into the Writing style field, which works.